**If AI writes the code now, doesn't that mean the Claude Code team has no engineering bottlenecks left?**

No. Fiona Fung, Director of Engineering for Claude Code and Claude Cowork, addressed this at Code w/ Claude SF 2026. She argued that for years engineering bandwidth was the expensive part of building applications, and that planning and shipping processes, first waterfall and then agile, were built around that cost. On the Claude Code team, she said, writing code, writing tests and refactoring rarely slowed things down anymore. The bottlenecks moved rather than disappeared, and verification, code review and security took their place. Generating a lot of code quickly raised questions such as "Is this code correct?" and "How is it maintained?"